"Test setup" for an Enterprise Frontier Safeguards (EFS) bucket is pressed by the company that registers the bucket when that bucket belongs to one of the company's customers. The customer's part comes before and after the CloudFormation deploy. Beforehand, it hands the company three details: the AWS account ID, the bucket's name and the AWS region. Afterwards, it tells the company that the deploy has finished so the company can run the test.